Hannah has inherited a note-taking app from a contractor who has since left. The handover notes say the app should use `claude-opus-5`, and she has to work out the earliest release of ClaudeForFoundationModels that included the model, because the team is not yet ready to move to Xcode 27 beta 5.

The answer is version 0.1.4. That release of ClaudeForFoundationModels, the package in the anthropics/ClaudeForFoundationModels repository, came out on 2026-07-24 and added `claude-opus-5`. It also suits the team's constraint, because the adoption of Xcode 27 beta 5 came afterwards, as a breaking change in version 0.2.0 on 2026-09-09. Hannah can set the dependency to 0.1.4. She should not confuse this model with `claude-opus-5-5`, which was added in version 0.2.1 on 2026-09-22.